**Q: We're on Slack Enterprise Grid, the Grid is connected to Claude, and one workspace has both its own Claude app install and the org-wide one. How do we make sure uninstalling there really deletes its Claude Tag data?**

The order matters. When the Grid is connected to Claude and an org-wide installation also includes the workspace, uninstalling the workspace's app might not delete the data Claude Tag stores on Anthropic's side, and Claude keeps responding.

To have the data deleted, ask a Slack Org Owner or Org Admin to remove the workspace from the org-wide installation first, and uninstall only after that. If you'd like to keep the data, leave the workspace's own installation in place, since an uninstall in this setup isn't guaranteed to preserve it.